Upfront exploration is heavier in Claude Opus 4.6 than in previous models, most of all at higher `effort` settings. The early work often improves the final result, but the model might also gather extensive context or follow multiple research threads unprompted. Prompts that encouraged thoroughness need three adjustments. Swap blanket defaults such as "Default to using [tool]" for targeted guidance such as "Use [tool] when it would enhance your understanding of the problem." Remove over-prompting such as "If in doubt, use [tool]," which causes overtriggering. If Claude Opus 4.6 is still overly aggressive, lower `effort` as a fallback.